At a game studio, a Java service uses an AI agent to sort player bug reports. Its instructions and tool list sit inside a one-off setup class that a former teammate ran from a laptop. The team wants those definitions kept as reviewable files with a history, like the rest of their configuration.

Claude Managed Agents (beta) has a recommended way to do this. Agents, which hold the model, system prompt and tools, and environments, which hold settings such as networking, are defined as version-controlled files. The Anthropic CLI, `ant`, syncs them:

```
ant apply
```

The setup class can then be retired. The Anthropic Java SDK still offers `client.beta().agents().create` and `client.beta().environments().create` for when provisioning must happen programmatically. In the recommended arrangement, though, the studio's service only calls `client.beta().sessions().create` with the stored agent ID.